Claude for Manufacturing's live-dashboard rules require every run to show its records in the reply, whether or not they were stored in the dashboard's database. The display takes the form of the summary table defined in `replies.md`, with the record key and the `data_complete` field shown under those names. A raw YAML block is never used. Showing the records lets someone check the numbers, and on a fallback run, where the dashboard was not updated, it states what would have been written.